**Which Compliance API object holds user member information**

Information about user members has its own object type in compliance responses from the Claude API's Compliance API. A developer looking for it will find it in the organization Users reference, the page that also documents `GET /v1/compliance/organizations/{org_uuid}/users`, the request for listing current user members of an organization. There, the object that carries user member information is named `UserListResponse`, and its heading spells the name out as "User List Response".